**Q: I'm styling button labels in my Claude MCP App and typed `font-weight-regular`, which was a guess. What are the weight variables really called?**

The 400 weight is named `font-weight-normal`. An MCP App receives four font weight tokens from the host client as CSS custom properties: `font-weight-normal` is 400, `font-weight-medium` is 500, `font-weight-semibold` is 600, and `font-weight-bold` is 700. A button label can use semibold:

```css
.button {
  background: var(--color-background-inverse);
  color: var(--color-text-inverse);
  font-weight: var(--font-weight-semibold);
}
```

Four tokens are available, but the design guidance for MCP Apps is to stick to two weights, regular and emphasized, for clear hierarchy without visual noise.